`/demand-received`, the demand-letter triage skill in Anthropic's claude-for-legal litigation-legal plugin, tells Claude where to put its output. Claude writes the triage to one file and copies or links the incoming letter beside it:

```
~/.claude/plugins/config/claude-for-legal/litigation-legal/inbound/[slug]/triage.md
~/.claude/plugins/config/claude-for-legal/litigation-legal/inbound/[slug]/incoming.[ext]
```

Both paths share the same `inbound/[slug]` folder, so the analysis and the original demand sit together.